**We have terminal users, Cowork users, and people in the Code tab, all behind the Claude apps gateway. Where does the cumulative metrics setting go for each?**

Set `OTEL_EXPORTER_OTLP_METRICS_TEMPORALITY_PREFERENCE` to `cumulative` wherever each kind of session reads it:

* **Terminal sessions**: the `env` block under a gateway policy's `cli` or `code` key.
* **Code tab sessions under a `code` policy**: the policy's `env` block, once you meet the conditions for `code` settings to apply.
* **Code tab sessions under a `cli` policy**: the `env` block of the client-side managed settings on the machine running the session. Over SSH, that's the remote host.
* **Cowork sessions that run on the user's machine**: the `env` block of the client-side managed settings on that machine.

When the variable goes in a machine's managed settings, also set `parentSettingsBehavior: "merge"` in that machine's highest-priority source, so sessions keep the policy Claude Desktop passes.